A founder has just watched an agent finish a week of chores in an afternoon. He is tempted to let it push changes straight into the product, and his co-founder asks how they would know if it got something wrong.

That question is the subject of the third rule in Anthropic's "The Claude Code guide for startups" (August 20, 2026), "Trust, but verify." It states: "You can't automate a process unless you have a reliable means of monitoring and verifying the outcome." The guide calls this the necessary corollary to Rule 2, "Automate the tedium."

For the founder, reliable monitoring and verification are therefore a condition of automating the process. The guide is explicit that none of the featured startups have agents merge to main, the primary code branch, and hope for the best. Many of them operate in highly regulated industries and require strong governance frameworks.